**Q: Am I right that the prior-auth-review-skill splits its work into two stages, one to assess and one to decide?**

Yes. The `prior-auth-review-skill` in the anthropics/healthcare repository uses a workflow of two stages, which it calls subskills. Subskill 1 is Intake & Assessment: it validates the data in the prior authorization request, extracts the clinical information and assesses medical necessity. Subskill 2 is Decision & Notification: it generates the authorization decision together with a notification for the provider. The two run in that order, and the final output is called an Authorization Decision Package. According to the skill's README, a human professional must review the recommendation before it becomes final.